Allow up to 2 hours after changing the answer to **Who reviews flagged cases?** in the Claude Console. The setting is for Claude Platform workspaces on Anthropic-managed storage, and you can use it only if the Console displays it. Selecting **My organization** is the off position and selecting **Anthropic** is the on position for Anthropic Human Review, also called Human Review, under which a small Anthropic team can review automated safety monitoring findings.